**I'm just tinkering and don't want to pay for tooling. I assume a free ngrok account is enough for the Hello World Zoom App in the Zoom plugin for Claude?**

Yes. The quick start for the Hello World Zoom App, part of the partner-built Zoom plugin in the anthropics/knowledge-work-plugins repository, asks for an ngrok account and notes that the free tier works. ngrok supplies the tunnel to your local server: you run `ngrok http 3000` and use the HTTPS URL it gives you.

The quick start has three prerequisites in total:

- Node.js 18+
- An ngrok account (free tier works)
- A Zoom Marketplace app of type "Zoom App"

The Marketplace app is where the Client ID and Secret come from, and you copy them into the project's `.env` file.